An IT technician at a community college runs a small C++ program on Linux that joins lecture sessions. One instructor has locked her session, and the program now gets turned away at the door with a numeric code.

In the Zoom Video SDK for Linux, a session that requires a password is joined by setting the password on the session context, as the Zoom plugin's troubleshooting guide shows:

```cpp
session_context.sessionPassword = "password";
```

The code he receives tells him which situation he is in. Error 3008, named Session_Need_Password, means the session requires a password. Error 3009, named Session_Password_Wrong, means the password is wrong. With 3008 he adds the `sessionPassword` line; with 3009 he checks the value with the instructor and corrects it.